# Troubleshooting Claude Saved Logins

Saved logins store a website username and password so that Claude can sign in for you in its browser.

**I never see an option to save.**
Check three things.
- *Availability:* the feature is a beta rolling out gradually on Pro, Max, and Ultra plans in the US.
- *App:* it works in Claude on the web, Claude for Mac on macOS 15 or later, Claude for iOS, and Claude Duet outside the Android and Windows apps. Claude for Android, Claude for Windows, and Claude in Chrome don't support it yet. The supported browsers are the cloud browser and the built-in browser in Claude for Mac.
- *Site:* saving may not be available everywhere. When Claude can't save a login for a site, it doesn't show the option.

**The login I just saved is gone.**
The site may have rejected the password. Claude may remove a newly saved login when that happens.

**I can't store a second account for the same site.**
The limit is one login per site.

**Claude told me to sign in to Claude again while saving.**
That step confirms your identity when you save a login as "Always allow," the mode that lets Claude sign in without asking.

**I chose "Always allow," yet Claude wants approval.**
This can be normal. Claude may ask when your message doesn't name the site, when you're on a new device, when you haven't signed in to Claude recently, or when the site splits sign-in across multiple pages.

**A scheduled task I already approved is asking again.**
Approval of an "Always allow" login for a task must be repeated after you edit the task, edit the login, log out of all devices, or leave Claude unused for about 45 days.